`/legal-clinic:draft`, a skill in the legal-clinic plugin of Anthropic's claude-for-legal repository, directs Claude to build a document from the clinic's practice-area template and fill in what the case facts support. Anything unsupported stays as an explicit placeholder: the skill says to "never fill with plausible-sounding invention." Wherever the draft makes a legal assertion, Claude is to mark it as a hypothesis that the student verifies, since the draft does not guarantee it as a conclusion.